# Code Review Questions for a Zoom Meeting SDK Web Integration

The questions below draw on the `zoom-meeting-sdk-web` skill from the partner-built Zoom plugin in GitHub's anthropics/knowledge-work-plugins repository. Client View is the SDK's full-page mode, and Component View is its embeddable mode.

**Does the code mix the two views?** According to the skill, they are completely different APIs with different patterns. Events are one place to check: `inMeetingServiceListener()` is the Client View mechanism, and `on()` with `off()` is the Component View mechanism.

**Is Client View started in the right order?** The quick start calls `ZoomMtg.checkSystemRequirements()`, then `ZoomMtg.preLoadWasm()` and `ZoomMtg.prepareWebSDK()` to preload WebAssembly, then `ZoomMtg.i18n.load('en-US')`, then `ZoomMtg.init()`, and last `ZoomMtg.join()` within the success callback of init. Language files must be fully loaded before init, so init belongs inside the load handler:

```javascript
ZoomMtg.i18n.load('en-US');
ZoomMtg.i18n.onLoad(() => {
  // ZoomMtg.init() is called here
});
```

**Which options does `ZoomMtg.init()` receive?** The quick start passes `leaveUrl`, `externalLinkPage` for external links, and `success` and `error` callbacks. It sets `patchJsMedia: true` for automatic media dependency fixes and `leaveOnPageUnload: true` for cleanup at page unload. It also sets `disableCORP: !window.crossOriginIsolated` to auto-detect SharedArrayBuffer, which HD video depends on.

**How often is the Component View client created?** `ZoomMtgEmbedded.createClient()` should run a single time rather than on each render.

**Are the Component View calls complete?** Inside a try/catch, the quick start awaits `client.init()` with the container element as `zoomAppRoot`, plus `language`, `debug: true` for debug logging, `patchJsMedia: true` and `leaveOnPageUnload: true`. It then awaits `client.join()` with `signature`, `sdkKey`, `meetingNumber`, `userName` and `password`.